**Side by side: Claude Opus 5 against the always-on thinking models**

Claude Opus 5 and three other models, Claude Opus 5.5, Claude Opus 5.6 and Claude Sonnet 5.6, look alike at first: all four think without being asked. They differ in whether thinking can be turned off and in how deep it runs by default. The table uses the Ruby SDK's spelling of the Claude API parameters. *Effort* is the `output_config.effort` setting.

| Request | Claude Opus 5 | Opus 5.5, Opus 5.6, Sonnet 5.6 |
|---|---|---|
| `thinking` omitted | Adaptive thinking | Adaptive thinking |
| `thinking: { type: "adaptive" }` | Same as omitting | Same as omitting |
| `thinking: { type: "disabled" }` at effort `high` or lower | Accepted | 400 |
| `thinking: { type: "disabled" }` at `xhigh` or `max` | 400 | 400 |
| Effort not set | `high` | `medium` |

**On by default versus always on.** Thinking on Claude Opus 5 is a default that a request may override, provided effort is no higher than `high`. On the other three it is always on, so no effort level makes `{ type: "disabled" }` valid.

**What is left to adjust.** On Opus 5.5, Opus 5.6 and Sonnet 5.6, a thinking budget returns a 400 as well. That leaves `output_config.effort` as the way to control depth. Code moved from Claude Opus 5 without an effort value drops from `high` to `medium`.

**Earlier versions.** The first row does not extend backward. On Claude Opus 4.7 and Claude Opus 4.8, a request that omits `thinking` gets no thinking at all, so an identical request body behaves differently there.